**Q: I'm a new clinic student, and the output from the Claude for Law School Clinics plugin is full of bracketed tags. What are they for?**

Those tags are confidence markers. The Claude for Law School Clinics plugin (`legal-clinic`, in Anthropic's claude-for-legal GitHub repository) has its skills flag confidence inline, so that you and your supervising attorney can see where the scaffold, meaning the starting structure it gives you, is uncertain and where it is asserting something. Examples include `[UNCERTAIN: specific reason]` and `[VERIFY: claim — check source]`. Read each one as an instruction to check that point yourself. The plugin's README states the rule this way: "Every marker is a prompt to verify — nothing marked is trusted."